A project lead at a publishing house keeps getting asked how far along the fact-checking job is and how much of its allowance remains. She wants one quick view instead of opening several files.

The Vouch plugin includes vouch-status for this. It prints a compact status dashboard for a vouch project, covering five things: current run progress, a phase breakdown, the last N runs, the budget balance and the latest adversary survival rate. The adversary is the part of Vouch that verifies claims, and the budget is the wallet that vouch-run debits per stage.

Timing is flexible, since vouch-status is useful at any point during or after a run. She can check it while stages are still executing to answer the progress question, and again once the run ends to see the remaining balance.